**Q: I saw something called Feature Dev in the Claude marketplace. What is it?**

Feature Dev is a plugin listed in the Claude marketplace at claude.com/marketplace/plugins/feature-dev. Its listing describes it as a "comprehensive feature development workflow with specialized agents for codebase exploration, architecture design, and quality review." In practice it covers the span of building a feature: one agent studies the code you already have, a second proposes ways to design the change, and a third reviews code for problems. These agents are named code-explorer, code-architect and code-reviewer, and they work within a structured workflow of seven phases that you start with the `/feature-dev` command.